A coding agent trims old tool output from its history and, on the same turn, moves the session to a different Claude model. Some of the earlier reasoning goes unused, and the engineer debugging it starts by hunting for the edit that caused the loss.

The order in which the Claude API examines a replayed `thinking` block suggests a different starting point. Two checks run in sequence. The model check comes first and asks whether the model now reading the block reads blocks from the model that produced it. Only then does the prefix check ask whether the conversation before the block is unchanged. A block the current model cannot read is dropped at the first step. The engineer should therefore begin by comparing the producing model with the current one, and look at the trimmed history once the pair is known to be compatible.